A communications officer is trading his Mac for a Windows laptop and hopes to bring his Claude chats and projects along. His administrator has turned on **Export and import between computers**, the Claude for Government setting that lets members export their Claude Desktop data as a zip file and import it on another machine. His plan still won't work, because both computers must run the same operating system.

The second requirement is that both computers have an up-to-date Claude Desktop. A colleague moving from one Windows laptop to another Windows laptop meets the first condition, and she should confirm that Claude Desktop is up to date on the old machine and on the new one before she exports and imports.